A sports league's data team has no headroom left: its Claude Enterprise MCP tunnel, which connects Claude to a match-statistics server, must run at the tunnel client limit. The team installs the tunnel stack with Helm and needs rollouts that never start an extra pod alongside the old ones.

For that case, use a rollout strategy that stops an old pod before it starts a new one. Add `strategy` under the existing `gateway` key in `values.yaml`, then apply the change:

```yaml
gateway:
  strategy:
    type: RollingUpdate
    rollingUpdate: {maxSurge: 0, maxUnavailable: 1}
```

The risk depends on the replica count. With this strategy and a single replica, the cluster has no connection while a rollout is under way. If the new pod then can't connect, the connection stays down. A one-replica cluster at the league would therefore be best upgraded away from match days.